**Worked example: three questions about the Zoom Meeting SDK on macOS**

A developer is adding Zoom meetings to a Mac app and is using the Zoom plugin for Claude, a partner-built plugin in Anthropic's knowledge-work-plugins GitHub repository. The plugin's macOS Meeting SDK pointer file lists three common question patterns, and the developer raises all three in turn.

*The interface.* The developer asks how to choose between the default UI and a custom UI, and leans toward custom. The plugin's practical guidance sets an order for this work: the join path is validated on the default UI first, and custom UI follows. The developer's first task is therefore a working join with the default interface.

*The host.* Next comes the question of how to handle start and join flows with host privileges. The relevant guidance from the plugin is to confirm auth/signature and role alignment before host actions. The developer verifies those items and only then moves on to the host actions.

*The delegates.* The third question is which service/controller delegates must be registered first. The pointer file lists this as a common question but does not itself give a registration order.

Later the developer wants to look up APIs and is also preparing an upgrade. The plugin names one document for both needs:

```
../macos/references/macos-reference-map.md
```

This reference map, given as a path relative to the pointer file, is the plugin's recommended resource for API discovery and for upgrade drift checks on macOS.